**Where the whole thing begins**

A developer making a planting-calendar app for allotment gardeners has a Google Cloud project, approval to spend, and no idea which screen to open first to get Claude.

Setup of Claude Models on Google Cloud (Anthropic managed), the Claude API run by Anthropic and billed by Google Cloud, starts with a purchase:

1. Go to Google Cloud Marketplace at https://console.cloud.google.com/marketplace.
2. Locate the listing called **Claude Models on Google Cloud (Anthropic managed)**.
3. Click **Subscribe** and finish the purchase flow. This requires Marketplace purchasing permission on the billing account.
4. Go back to the listing and click **Manage on Console**.

That last button opens the Claude page in the Google Cloud console, where the remaining setup steps continue. A developer whose company has an existing discount should contact the Anthropic or Google Cloud account representative before subscribing, because discounts don't reach past usage.